**Q: We've shipped to other marketplaces before. For Claude's connector directory, how does Verified review differ in practice from the Community approval?**

Community approval is the default outcome: Anthropic scans the submitted MCP server automatically for policy compliance and approves it under the Community label. Verified review is higher touch and slower, and in it Anthropic's reviewers run a functional test of each tool. That puts the directory's functional quality criteria directly under examination. Each tool has to return a successful response when called with valid parameters, and a bare "Bad Request" or "Internal Server Error" with no detail fails review. Listings reach Verified review when Anthropic escalates them after they're flagged as highly useful to Claude users.